**Break share and first-break turn as re-measure figures**

Break share and first-break turn are the two numbers compared after preserved-thinking fixes on Claude API models such as Claude Fable 5.2 and Sonnet 5.5+. The former is the proportion of conversations in which a history edit invalidated `thinking` blocks; the latter is the turn where that first happened. Both come from re-running the replay probe on the same slice (set of replayed conversations), once the first-break pairs, the requests where each conversation first broke, show no remaining edits. The reference point is the previous kept state of the code.